An organization shopping for the Claude Enterprise plan isn't limited to Anthropic's online checkout or a conversation with Anthropic's Sales team. Those two routes are known as self-serve and sales-assisted, respectively. A third channel also carries the Enterprise plan, with a listing at aws.amazon.com/marketplace/pp/prodview-nnvi6wff6ef6m, and that channel is the AWS Marketplace.